# Self-test: which Claude Code release introduced it?

Each item describes a need. Decide whether the answer came in Claude Code 2.1.118 (April 23, 2026) or 2.1.120 (April 28, 2026), then read the explanation.

**1. A CI job must run `/ultrareview` with nobody at the keyboard.**
2.1.120. It added `claude ultrareview [target]` for CI and scripts. The subcommand writes findings to stdout, offers `--json` for raw output, and returns exit code 0 on completion or 1 on failure.

**2. A hook has to call a tool from an MCP server directly.**
2.1.118, which introduced `type: "mcp_tool"` for hooks.

**3. A Windows laptop has no Git for Windows.**
2.1.120. Git Bash ceased to be a requirement, and PowerShell serves as the shell tool when it is absent. The release in between, 2.1.119 (April 23, 2026), had already made PowerShell tool commands eligible for auto-approval in permission mode, like Bash commands.

**4. Someone types `/cost` and lands in `/usage`.**
2.1.118. That release merged `/cost` and `/stats` into `/usage` and left both as typing shortcuts to the relevant tab.

**5. A marketplace author wants `claude plugin validate` to accept `$schema`.**
2.1.120. The validator began accepting `$schema`, `version` and `description` as top-level keys of `marketplace.json`, plus `$schema` in `plugin.json`.

**6. A developer wants `--continue` to pick up a session that attached the present folder with `/add-dir`.**
2.1.118. Both `--continue` and `--resume` learned to find sessions that had added the current directory that way.